**Q: I've negotiated plenty of NDAs where a clause was past saving. Does the nda-review skill in Anthropic's commercial-legal plugin ever allow a full replacement, and what am I supposed to tell the other side?**

It allows one in a single situation: when the counterparty's version is so far from your team's position that surgical edits would be harder to read than a fresh draft. When that happens, the skill tells Claude to say so in the transmittal, the note that accompanies the redline, and it supplies sample wording:

> "We've replaced §8.2 rather than marking it up because the changes were extensive. Happy to walk you through the delta."

The note states that a replacement was made, gives the extent of the changes as the reason, and offers to go through the differences.